**A -32601 reply when asking what can be watched**

Oleg's desktop assistant connects to many Model Context Protocol (MCP) servers. When it asks one of them what it can subscribe to by calling `events/list`, the reply is error `-32601`, and he wonders whether his request is malformed.

That reply is the expected one from a server without the MCP Events Extension (SEP-3415, created 2026-10-05, status Final). A server that does not offer the extension answers `events/*` requests with `-32601` (Method not found). Oleg's client should treat events as unavailable on that server. In the opposite case, a client that does not implement the extension never sends `events/*` requests at all.

He should also check the protocol revision in use, because the extension is not defined under revision `2025-11-25` or earlier.